On Monday morning an internal audit manager lists four chores: plan next quarter's control testing, pull items to check for the purchasing control, set up a blank document for a new tester, and decide how serious a failed control is. He asks whether one tool fits all four.

The sox-testing skill in Anthropic's Finance & Accounting plugin (repository anthropics/knowledge-work-plugins) names these same uses. It is meant for planning quarterly or annual SOX 404 testing, which tests internal controls over financial reporting. It is also meant for pulling a sample for a control in revenue, P2P (procure-to-pay), ITGC (IT general controls) or the close. Its other two uses are building a testing workpaper template and evaluating and classifying a control deficiency.

His purchasing sample falls under P2P. The skill gives no audit or legal advice, so qualified financial professionals should review its output before it enters audit documentation.